# Design note: a remote session viewer on the TypeScript Agent SDK

**Goal.** A remote client displays a running session, measures responsiveness, and stays correct across restarts and resumes.

**Live output.** We set `includePartialMessages` to true, because `SDKPartialAssistantMessage` (`type: "stream_event"`) is not emitted otherwise. Its `event` field is the Anthropic SDK's `BetaRawMessageStreamEvent`.

**Latency.** The viewer records `ttft_ms`, the time to first token in milliseconds. Only `message_start` events have it, so a missing value on any other event is normal.

**Linking output to prompts.** Claude Code can put `user_message_uuid` and `user_message_uuids` on a turn's first non-ping stream event, subject to its conditions for those fields. They can show up again later in the same turn, when the message being answered changes, so the viewer updates its link every time it sees them. When a turn continues one that was cut off by a restart, those same events include `resume_reason`, which the viewer displays beside the turn.

**Compaction.** A `system` message with `subtype: "compact_boundary"` (`SDKCompactBoundaryMessage`) marks where the conversation was compacted. The viewer draws a divider labelled with `compact_metadata.trigger`, which is `"manual"` or `"auto"`, and the numeric `compact_metadata.pre_tokens`.

**Worker exit.** On graceful teardown the stream includes `SDKWorkerShuttingDownMessage` (`subtype: "worker_shutting_down"`). The host CLI sets `reason` to a short snake_case string, for example `"host_exit"` or `"remote_control_disabled"`. Showing it spares the user from waiting until a heartbeat timeout. The viewer keeps its own flag for whether it is streaming live and acts on the message only then, because resuming a session replays past instances, and those must be ignored.